Enabling customer-managed encryption keys (CMEK) begins with the Anthropic account team. CMEK is an optional feature: an organization creates a key in its own AWS KMS, Google Cloud KMS, or Azure Key Vault, and Anthropic uses it to encrypt certain data at rest that Claude stores. An eligible organization that wants the feature turned on contacts its account team at Anthropic.